When someone should no longer be a member of an organization on the Claude platform, the request to send is `DELETE /v1/organizations/users/{user_id}`, with their user ID substituted for the placeholder. The beta organization Users API calls this endpoint Remove User, and it is the only one of the five Users endpoints that uses `DELETE`.